**"Run without asking": opting out of "Judge risky actions" for a new agent**

Saying "run without asking" while onboarding a new agent in Claude Code opts out of the default permission policy. That default is `auto`, also called "Judge risky actions", and it lines up with what the Claude Console does. It covers two groups of tools: the built-in tools of the new agent and the MCP tools of a quickstart template. Version 2.1.318 introduced the default on November 4, 2026, as a change to the command `/claude-api managed-agents-onboard`.